**Worked example: which tokens count toward a Claude API ramp limit**

A ramp limit caps how fast an organization's token usage on a Claude model can grow. It equals the organization's highest per-minute usage of that model in the recent past plus a step. Working out whether a traffic increase fits requires knowing which tokens are counted.

Consider a request that reads a 200,000-token document from the prompt cache and adds a 50-token question after the last cache breakpoint. The response reports `cache_read_input_tokens` of 200,000 and `input_tokens` of 50. Total input is 200,050 tokens, but only 50 count toward the input ramp limit, because cache reads are excluded. The earlier request that wrote the document to the cache was different: its `cache_creation_input_tokens` did count, along with its uncached input. The input tokens per minute (ITPM) rate limit counts tokens the same way.

Generated tokens go into a separate tally, since ramp limits count input and output independently. Excluding cache reads helps on the input side, while output growth must still stay within its own ramp limit.

Now suppose the team raises traffic. Each minute it may exceed the recent peak by up to one step, and each successful minute at a higher level lifts the limit, until it reaches the rate limit.

Two boundaries matter when the workload changes. Ramp limits can apply to any model, so no model should be assumed exempt. Fast mode requests (`speed: "fast"`) have ramp limits of their own, apart from those for standard-speed usage of the same model.